Errors in the Rust quickstart for the Claude API are passed upward with the `?` operator, starting with client creation in `Client::from_env()?`. The `main` function therefore has a result type and ends with `Ok(())`. It is asynchronous as well, carrying the `#[tokio::main]` attribute, and it draws its request types (`MessageCreateParams`, `MessageParam`, `Model`) from `anthropic::types::messages`. The return type that the Anthropic Rust SDK supplies for this signature is `anthropic::Result<()>`.

```rust
#[tokio::main]
async fn main() -> anthropic::Result<()> {
    let client = Client::from_env()?;
    Ok(())
}
```